**A curl command that deletes a Skill**

*Just need a curl command to delete a Skill on the Claude API. I have my API key and the Skill's ID.*

Put the key in `ANTHROPIC_API_KEY` and the ID in `SKILL_ID`, then run:

```bash
curl https://api.anthropic.com/v1/skills/$SKILL_ID \
    -X DELETE \
    -H 'anthropic-version: 2026-10-21' \
    -H "Authorization: Bearer $ANTHROPIC_API_KEY"
```

The command calls the Delete Skill endpoint at `api.anthropic.com`. The flag `-X DELETE` sets the HTTP method, the `anthropic-version` header is set to `2026-10-21`, and the API key travels as a bearer token in the `Authorization` header. On success you get HTTP 200 and a JSON object whose `type` is `"skill_deleted"`.